**Code execution tool: network access**

The code execution tool in the Claude API runs inside a container where internet access is completely disabled for security. No outbound network requests are allowed. One consequence concerns dependencies: Claude can't download or install additional packages at runtime, so only the pre-installed libraries are available to the code it writes. That set includes commonly used Python libraries such as pandas, numpy and matplotlib.